AlloyDB is a plugin listed in the Claude plugin marketplace on claude.com, where it carries the "Anthropic verified" label. Its listing describes what it does in one sentence: "Create, connect, and interact with an AlloyDB for PostgreSQL database and data." The plugin therefore covers three kinds of work with that database: creating one, connecting to it, and interacting with both the database and the data it holds.